**Answering a teammate's permission prompt from Remote Control**

*Q: I follow my Claude Code session through Remote Control. If an agent teammate stops to ask permission for something, do I have to go back to the terminal to answer?*

Not for an in-process teammate. Claude Code 2.1.336, released December 3, 2026, added the ability to answer an in-process agent teammate's permission prompt from Remote Control. When such a teammate asks for permission, you can give your answer from Remote Control. The addition named in-process agent teammates specifically, so that is the kind of teammate to count on it for. An install older than 2.1.336 predates the feature, and `claude --version` shows which version you have.